**Withdrawing or replacing an attestation on a user profile**

A platform that Anthropic has approved for attestations can withdraw one from a Claude API user profile by sending its key with `null`. Sending a value, which describes how the platform established the attestation, overwrites the stored value entirely, and unsent keys stay put. The field is `policy_attestations` in the beta Update User Profile request (`POST /v1/user_profiles/{user_profile_id}`). The request must carry the beta header `platform-efs-attestation-2026-11-05`, and a key outside Anthropic's published attestation keys is refused.

```json
{
  "policy_attestations": {
    "efs_edc_20261119": null
  }
}
```